The default auto-compact threshold in Claude Code is the point at which a conversation is compacted when you haven't set an auto-compact window yourself. As a general rule, that point is the model's context limit. Exceptions include Sonnet 4.6 and Opus 4.6 without extended context, which compact at the 200K boundary, and current models with a native 1M window (the Fable models, Sonnet 5 and later, Haiku 5.5, and Opus 4.7 and later), which compact near 400K tokens, or later in some cases. Cloud sessions can compact before any of these thresholds.